**Four unlink methods, compared by reach**

Linked billing (Claude Platform OAuth, beta) provides these ways to unlink a customer:

| Method | Ends |
| --- | --- |
| Revocation request with `connection_id` | One connection |
| Revocation request with `user_profile_id` | All of your app's connections on the profile, including any made after you stored your IDs |
| **Unlink** under **Linked customers**, app's **Overview** tab | The connection to that app only |
| **Unlink** on the User profiles page | Connections to all of your apps, test apps included |

Each one stops new customer-billed requests until you exchange the code of a new approval.